Priya has just joined a team that deploys legal agents behind its own workflow engine. She cloned Anthropic's claude-for-legal GitHub repository and wants to know which file defines the coordinating agent and which files define its helpers.

The answer is in the `managed-agent-cookbooks/` folder. A cookbook is one of the repository's five managed-agent configurations, and every cookbook directory has the same four parts:

```
managed-agent-cookbooks/<name>/
  agent.yaml
  subagents/*.yaml
  steering-examples.json
  README.md
```

`agent.yaml` is the orchestrator, the coordinating agent Priya was looking for. The YAML files under `subagents/` are the leaves, meaning the subagents beneath the orchestrator. Alongside them sit `steering-examples.json` and the cookbook's own `README.md`. Because the repository's CLAUDE.md describes this layout for each cookbook, Priya can open any of the five and expect to find the same parts.